**Q: What happens to a Claude Managed Agents session while it waits for a human reviewer? And can I ship the notebook's streaming loop as is?**

The human-in-the-loop wait is durable. The session sits idle server-side via `requires_action`, the native pause in Claude Managed Agents, until your application responds. The streaming loop is a different matter: the simple loop in the Claude Cookbook's MongoDB Atlas fraud-review example is meant for development. In production, drive the session from a durable backend with the webhook pattern. In that example the pause is what lets the agent stop on a risky transaction and hand the call to a person before a verdict is written back to MongoDB.